Agent work on the Claude API splits into three jobs, each handled by its own beta API. Configuring a sandbox template for agent sessions uses `POST /v1/environments` and `GET /v1/environments`, the Environments API. Running a stateful agent session in a managed cloud sandbox uses `POST /v1/sessions` and `GET /v1/sessions/{id}/events/stream`, the Sessions API. Defining an agent configuration for Claude Managed Agents that is versioned and can be reused goes through `POST /v1/agents` and `GET /v1/agents`, which belong to the Agents API.